A tabletop game publisher generates long campaign chapters with Claude. Short prompts work everywhere, but from the office network the long chapters sometimes die with nothing returned. The code sets a large `max_tokens`, the cap on output length, and waits for the entire reply in one piece.

Some networks drop a connection that has been idle for a while. When that happens, the request can fail or time out before any response from Anthropic arrives. With the Anthropic Python SDK, avoid pairing a large `max_tokens` with a non-streaming call, and consider the streaming Messages API for longer-running requests.

The SDK offers two ways to stream: pass `stream=True` to `client.messages.create(...)`, or open a `with client.messages.stream(...) as stream` block. For the publisher, the chapter requests are the ones to move to streaming.